An engineering director with a huge codebase figures the fastest way to find more security bugs is to launch many more AI agents at once. Does that work?

Anthropic's guide "Using LLMs to secure source code," from May 27, 2026, reports that teams who brute-forced discovery quickly hit diminishing returns. One said: "We initially tried to just horizontally scale and send more agents, but saw limiting returns." Another increased focus areas and parallel agents and got "tons of issues", most of them duplicates of each other.

Anthropic recommends three stages. The model first makes a pass over the system to partition the search space, such as by attack surface, endpoint or component. Those partitions then go to parallel discovery agents, so they don't converge on the same shallow bugs. Finally, a system-level pass takes the partition-level findings as context and searches for vulnerabilities.